# Design note: an inventory table for MCP tunnels

**Goal.** Keep a local record of every MCP (Model Context Protocol) tunnel that our tooling creates through the Claude API.

**Endpoint choice.** We build on the Tunnels API at `/v1/tunnels`. It replaces the Admin API's `/v1/organizations/tunnels` endpoints, which are kept available during a migration window. The Tunnels API is in research preview, needs `anthropic-beta: mcp-tunnels-2026-06-22` on its requests, and may change without a deprecation period, so the mapping from response to table lives in a single function.

**Columns.** `POST /v1/tunnels` responds with a `BetaTunnel` object, which describes one tunnel through the fields `type`, `id`, `archived_at`, `created_at`, `display_name` and `domain`.

| Field | Storage decision |
|---|---|
| `type` | Not stored, since it is always `"tunnel"` |
| `id` | Primary key |
| `domain` | Unique constraint across all rows |
| `created_at` | Timestamp, never null |
| `archived_at` | Timestamp, nullable |
| `display_name` | Text, nullable |

**Why `domain` can be unique across all rows.** Anthropic assigns each tunnel a globally unique hostname and never reuses it. Archiving a tunnel does not release the name. A hostname found in an old log therefore maps to exactly one tunnel, and archived rows cannot collide with new ones.

**Timestamps.** Both time fields arrive as RFC 3339 datetime strings. `created_at` marks when the tunnel was created. `archived_at` marks when it was archived and is null otherwise, so a null in that column is our test for a tunnel that is not archived, and no separate status column is needed.